**`merge` on a Claude Approvals classifier input**

An input is a value that a rule sets for a classifier run, and its `merge` key in `def.yml` decides what runs when rules ask for different values on one pull request. With `left` or `right`, one run uses the word that stands earlier or later in `values`. With `min` or `max`, one run uses the smaller or larger number. With `list`, one run gets every word asked for. Leaving `merge` out produces a separate billed run for each value. Claude Approvals is in public beta on Team and Enterprise plans.

```yaml
inputs:
  rigor: { values: [quick, thorough], merge: right, default: quick }
```